Apart from supplying API keys, a reader should be able to run an Anthropic Cookbook notebook without changing anything. The notebook should avoid deprecated API patterns, specify its dependencies, carry relevant tags and belong to a primary category. Model names should be non-dated aliases, which rules out a dated ID such as `claude-sonnet-4-5-20250929`. These conditions appear among the Technical Requirements that the cookbook-audit skill in the anthropics/claude-cookbooks GitHub repository checks.